Hana maintains an MCP gateway and wants any instance to answer any request without remembering earlier ones. Her idea touches how messages flow through the whole protocol, so she assumes it is too broad for a group with "transports" in its name.

It fits there. The MCP Transports Working Group covers what its charter calls transport-adjacent protocol architecture: protocol-wide message-flow concerns that scalable, interoperable transport bindings require. The named examples are request association, per-request metadata, stateless operation, and migration from legacy initialization and transport-session models. Hana's goal is stateless operation, and moving her users off an older session-based setup is the migration item.

There is a limit she should respect when writing up the problem. Application state and the meaning of an application session are outside the group's scope, so her proposal should stay with message flow and bindings.